**Two ways to hand a key to the Voyage AI Python client**

To authenticate Python code with Voyage AI embedding models, you can either let the library find the key or supply it yourself. If the key is already exported as `VOYAGE_API_KEY`, nothing has to be passed, because `vo = voyageai.Client()` picks up that environment variable on its own. When you prefer to provide the value in code, the constructor argument is `api_key`:

```python
import voyageai

vo = voyageai.Client(api_key="<your model API key>")
```

Model API keys come from MongoDB Atlas and work with release 0.3.7 of the `voyageai` package onward.